One product manager, two requests. For a grant-writing assistant, she wants the history condensed exactly when a user finishes a proposal section. For a companion brainstorming chat with no natural breakpoints, she wants it condensed whenever it gets too big, with nobody watching.

Claude Platform supports two kinds of compaction, meaning the replacement of older context with a summary, and they differ in who chooses the moment. With on-demand compaction, the developer decides when the summary is written, which matches the finish-a-section case. With threshold compaction, the API writes the summary automatically once the conversation reaches a token threshold, which matches the open-ended chat.

For the brainstorming chat, the team opts in on the Messages API by adding a `compact_20260112` edit to `context_management.edits` and sending the beta header `compact-2026-01-12`. Threshold compaction is in beta, and its default trigger is 150,000 input tokens.